**One refused value blocks the whole Claude Tag channel update**

A single refused value is enough to stop every change in a request that updates a Slack channel's Claude Tag settings. The acceptable values sent alongside it are not saved either, so the request has to be corrected and sent again with all of the intended changes. This all-or-nothing rule applies to `POST /v1/organizations/claude_tag/slack_channels/{id}`, the Claude API's beta Update Slack Channel endpoint.